The exact filename and the SharePoint site name are two details that can help Claude's Microsoft 365 connector locate a document it hasn't found. Search by the file's exact name. If you're connected with a work or school account, also name the specific SharePoint site. The site tip doesn't apply to personal Microsoft accounts, which connect Outlook and OneDrive.